Two tickets land on the same engineer at a ticketing marketplace. The finance operations lead wants to know what Claude cost the company in total. The security team wants to see individual events: who created a chat, and when. He hopes that counting the events will satisfy both.

Different Claude Platform APIs serve these requests. Aggregated usage and cost figures come from Anthropic's two analytics APIs, the Claude Enterprise Analytics API and the Claude Code Analytics API, which are meant for IT, FinOps, and platform teams. The cost ticket belongs there.

Per-event records come from the Compliance API, aimed at security, legal, and compliance teams. An `Activity` record from `GET /v1/compliance/activities` describes one event, with fields such as `actor`, `type`, and `created_at`. The two API families use different keys and are provisioned separately, so he needs access to each.